**Troubleshooting: an MCP tunnel installed with Helm fails to authenticate or connect**

This entry applies to the Anthropic Helm chart for MCP tunnels on Claude Platform (research preview) with programmatic access, where a setup component authenticates to the Tunnels API through a Workload Identity Federation rule.

**Compare the audiences first.** The rule's audience and the chart's audience have to be identical byte-for-byte. A mismatch is easy to create, as the Claude Console form proposes `https://api.anthropic.com` and the chart's default, `api.anthropic.com`, carries no scheme. Change the rule to `api.anthropic.com`, or change the chart in `values.yaml`:

```yaml
api:
  wif:
    audience: "https://api.anthropic.com"
```

**Inspect the subject and scope.** When both the release and the namespace are named `mcp-tunnel`, the rule should show subject `system:serviceaccount:mcp-tunnel:mcp-tunnel-setup` and scope `workspace:manage_tunnels`, and the cluster's OIDC issuer should be registered.

**Account for a different release name.** Helm's `fullname` convention determines what the setup component's ServiceAccount is called, so a subject copied from the default case may be wrong. This command prints the ServiceAccount names for comparison with the rule:

```bash
helm template <release> ... | grep -A2 'kind: ServiceAccount'
```

**Test outbound paths.** The cluster must be able to reach `api.anthropic.com` over 443 TCP. The tunnel edge uses port 7844 and requires UDP as well as TCP.

**Look at the Service CIDR when routes point inside the cluster.** The tunnel validates upstream IP addresses, and some managed Kubernetes distributions place Service addresses outside the standard private ranges. For routes to in-cluster Services on those distributions, add `gateway.config.upstream.allowed_ips` to `values.yaml`.